**My communications team wants Claude to make posters and slide decks in Claude Desktop. How do we allow that in Claude for Government, and do they lose their work if we change our minds?**

Two beta settings on the admin portal's **Config** page control this. **Artifact types > Design** lets members ask Claude for a design, such as a mockup, poster, or web page. **Artifact types > Slides** lets them ask for a slide deck. In both cases members can edit the result with Claude. Each setting is off by default and needs Claude Desktop 6.6395.0 or later.

Switching one off later deletes nothing. Members keep the designs or decks they have but cannot start new ones of that type while it is off.